A fan-site administrator assumes that only the company filing copyright complaints takes any legal risk, and that pushing back costs him nothing even if his grounds are shaky. The takedown skill in the ip-legal plugin of Anthropic's claude-for-legal repository warns otherwise. Its gate, displayed before a DMCA counter-notice is delivered, says: "The perjury statement is real. §512(f) liability runs in both directions — senders and counter-senders."

Liability under §512(f) can therefore reach the party who sends a takedown notice and the party who answers with a counter-notice. The administrator would be swearing, under penalty of perjury, to a good faith belief that his material was removed or disabled through mistake or misidentification. In `/ip-legal:takedown --counter`, the gate asks him to confirm that belief, and to confirm that an attorney has reviewed the document, before it leaves.